More conservative tool use is a trait of recent Claude Opus models, and it affects how Claude API tools should be described for them. A description that spells out the situations in which the tool should be called produces a measurable lift in the should-call rate on these models. For a price lookup, that could be "Call this when the user asks about current prices or recent events". Statements of this type are known as trigger conditions.